The personal account option in Claude's Microsoft 365 connector lets people connect a personal Microsoft account, such as an Outlook.com, Hotmail, Live or MSN account. It is offered on Free, Pro, Max and Ultra plans and isn't shown on Team and Enterprise plans. The option chosen matters: signing in with a personal account through the work or school option gives an authentication error.